**Where do I read release notes when checking a plugin?**

Using the Claude Platform Plugins API. A create failed, a plugin with my name now exists, and I want to compare `release_notes` to see whether my upload made it. Which notes do I compare for a whole plugin?

**Answer:** Use the version that the plugin's `latest_version_id` names. Get the plugin, take `latest_version_id` from it, read that version, and compare its `release_notes` with the value that you uploaded.

The comparison matters when you don't know your key's `api_key_id` or when several runs share the key. It goes alongside the `created_by` check, where the creator should be an `api_actor` with your key's ID. If that version's `release_notes` turns out to be `null`, treat the plugin as not yours.